**Q: I leave Claude Code running overnight with `--dangerously-skip-permissions`. If it hits a risky `rm` and asks me about it, does it sit there until morning?**

Not since Claude Code 2.1.281. That release changed the dangerous `rm` prompt, both under `--dangerously-skip-permissions` and in auto mode, to wait 2 minutes for an answer. When nobody responds in that time, Claude Code denies the command and includes a hint to rewrite it, so an unattended session keeps going. Silence therefore leads to a denial rather than to the deletion being run. Anyone who doesn't want the timeout can turn it off with an environment variable:

```bash
export CLAUDE_CODE_DISABLE_DANGEROUS_RM_TIMEOUT=1
```